A contractor building an in-house MCP server for a warehouse wants a private error number for "scanner offline". She sees codes up to `-32027` in use and plans to take the next one. That choice lands in a range that does not belong to her.

As the MCP Events extension proposal (SEP-3415, created 2026-10-05, status Final) describes, the MCP core specification splits the JSON-RPC implementation-defined error range in two. Codes from `-32000` to `-32019` are left to implementations, and the specification never defines them. Codes from `-32020` to `-32099` are allocated sequentially by the specification; `HeaderMismatch` (`-32020`) sits there, and SEP-3415 requested the next five codes in that range for its new errors.

She picks a number between `-32000` and `-32019` for her scanner error, where no code defined by the specification will collide with it.